Parallel Search is a plugin listed in the Claude marketplace at claude.com/marketplace/plugins/parallel-search. Its listing describes it as offering "Web search, web research, and web scraping for public pages." The scraping it advertises is stated for public pages. The page carries an "Add to Claude" link, which is how a user adds the plugin to Claude.